**Q: Claude Code on my teammate's machine still answered a few minutes after our admin ran the Claude Enterprise sign-out. Did it skip non-browser apps?**

It covers them. The Admin API's beta endpoint `POST /v1/organizations/users/{user_id}/sign_out` ends the OAuth tokens that were issued for your organization, no matter which app is holding them. Claude Code is included, and so are third-party apps, and each has to sign in again.

Timing may explain what you saw. A token almost always stops working immediately, but the upper bound is one hour. If the app still works after that hour, check whether it uses a credential the request can't end, such as an API key, a token for another organization, or a token issued to the person's account rather than to an organization.